Fivefold revenue growth and a doubling of internal productivity within one year are two figures from an Anthropic customer case study, covering the year leading up to it. A third result concerns engineering speed: going from prototype to production had taken months, and it took weeks once the team adopted the Claude Agent SDK, Anthropic's tools for building agents on Claude Code. The company behind these results is AirOps, which makes an AI search visibility and content platform for marketing teams.